When one kind of agent work calls for plotting packages and another calls for web development packages, the two container setups can be kept apart in Claude Managed Agents. The approach is to define a separate template per use case, each with its own package set, and reuse it for sessions of that kind. These templates, from which containers are spun up in Anthropic's infrastructure, are called environments, and every new session names one by its `environment_id`.